The URL is right, the tag key ID is right, and yet a backend developer's hand-written HTTP request for his company's Claude project labels keeps returning `404`. A colleague fetches the same list with the `ant` CLI and has no trouble.

The difference is a header. Each request to List Project Tag Values in the Claude Admin API has to carry:

```
anthropic-beta: ce-project-tags-2026-10-09
```

The SDKs and the `ant` CLI add it automatically, which explains the colleague's success. Raw HTTP code must set it explicitly, and leaving it out produces `404`.

That status has a second cause: an organization that doesn't have access to project tags also gets `404`. The Admin API for project tags is in beta for eligible Claude Enterprise organizations, so if the header is present and the error persists, access is the next thing to check.